The CNA TAIWAN NEWS connector, which links Claude to Taiwan's CNA (中央社), lists 18 tools in its Claude marketplace entry. Four are news tools, four search photos and video, three are fact-check tools and four are render tools. The remaining three fall outside those groups: `cna-translation-lookup`, `cna-word-map` and `o-info-search`.